Months ago, a farm-equipment dealer's developer gave the main parts-lookup agent a helper agent for warranty questions, and nothing calls that helper anymore. Now new sessions fail with a 400 that names a model the main agent doesn't use.

The error is `does not support async tools` (code `async_tools_unsupported`) from Claude Managed Agents, which is in beta under the header `managed-agents-2026-04-01`. When a session is created with async tools, the API checks more than the agent's own model. It also checks the model of each predefined agent that the agent lists, including one that the session never starts. The idle warranty helper is therefore enough to block creation.

The developer should match the model named in the message to the listed predefined agent, then choose a model for it that supports async tools. Alternatively, omitting `async_tools` creates the session without async tools.